# Troubleshooting entry: my Python loop gets stream objects, not messages

**Applies to:** the tool runner in Anthropic's Python SDK, a beta helper that executes tools and repeats the API call for you.

**Symptom.** After adding `stream=True` to `client.beta.messages.tool_runner(...)`, the value produced by `for x in runner` is no longer the turn's finished message.

**Cause.** This is the intended result of the parameter. Streaming exists so that you can process each turn's response incrementally, and for that reason the runner yields one `BetaMessageStream` per iteration. A turn corresponds to one API call. The events are inside the stream object, one level down.

**Fix.** Add an inner loop to read the events, and call `get_final_message()` on the stream wherever you need the accumulated message for that turn. In this example, `calculate_sum` is a tool already defined with the `@beta_tool` decorator.

```python
client = anthropic.Anthropic()

runner = client.beta.messages.tool_runner(
    model="claude-opus-5-6",
    max_tokens=1024,
    tools=[calculate_sum],
    messages=[{"role": "user", "content": "What is 15 + 27?"}],
    stream=True,
)

for message_stream in runner:
    for event in message_stream:
        print("event:", event)
    print("message:", message_stream.get_final_message())

print(runner.until_done())
```

**Check the indentation of each call.**

1. The event handling sits in the inner loop and runs once per event.
2. `message_stream.get_final_message()` follows the inner loop but stays inside the outer one, so it runs once per turn.
3. `runner.until_done()` is a method of the runner, not of a stream, and it comes after the outer loop.

If the "message:" line appears many times for a single API call, `get_final_message()` has been indented into the event loop. Move it out one level.